A customer who mentions a package still missing after more than two weeks has asked no question, yet might want the order status. A Claude classification prompt can be prepared for such messages by pairing real customer wording with the intent behind it. Where intents are especially subtle, explaining in the prompt how they differ lets Claude carry that distinction over to further tickets. This edge case in ticket routing is the implicit request.